Suppose new Claude Managed Agents sessions for one user begin failing while that user's earlier, still-running sessions carry on. That pattern matches an archived vault. Vaults are the beta feature that stores an end user's third-party credentials, and each new session names them in its `vault_ids` parameter. Archival makes any later session pointing at the vault fail, but it does not stop sessions in progress.